# Worked example: which proxy does the agent get at session start?

A company runs Claude Desktop on 3P with inference through its own gateway. No proxy keys are set in managed configuration, and the OS points at a PAC (proxy auto-configuration) script.

The app window follows that script and evaluates it request by request, so sign-in traffic and marketplace sync can take different routes. The agent, which is the Claude Code engine behind sessions in the Claude and Code tabs, never reads the OS settings. At session start the app asks the OS one question on its behalf: which proxy applies to the inference endpoint? Here that is the gateway URL. For Google Cloud's Agent Platform, Amazon Bedrock or Microsoft Foundry it would be the provider endpoint.

**Case 1: the answer is `http://proxy.example.com:8080`.** The agent receives that single proxy:

```
HTTPS_PROXY=http://proxy.example.com:8080
HTTP_PROXY=http://proxy.example.com:8080
NO_PROXY=localhost,127.0.0.1,::1,.local
```

**Case 2: the answer is a direct connection, and no `http://` or `https://` proxy has been named for the gateway since launch.** The agent gets no proxy variables and connects directly. That outcome has an exception: it does not apply when the OS has named an `http://` or `https://` proxy for the endpoint since Claude Desktop started.

**Case 3: the answer is a SOCKS proxy.** The app skips it, since it passes only `http://` and `https://` proxies to the agent. What happens next depends on history. If case 1 occurred earlier in the same run of Claude Desktop, the agent uses `http://proxy.example.com:8080`, the last such proxy named for the gateway. If no such proxy has been named since launch, the agent connects directly.